**Q: Does the Claude Code file-sending feature work with any MCP server I've added, or only certain ones? What about Google Drive?**

Only certain ones. File transfers, which are in beta, need a connector that was added in claude.ai from the Anthropic Directory (https://claude.ai/directory), Anthropic's list of reviewed connectors, and the connector has to support file transfers.

Google Drive is a separate case, along with Gmail and Microsoft 365. Those three connectors don't go through this transfer feature; they handle files with their own file tools instead.